**Token usage of Claude Code agent teams**

Agent teams, the experimental Claude Code feature in which a lead session coordinates teammates, use significantly more tokens than a single session. Each teammate has its own context window, so token usage scales with the number of active teammates. The extra tokens are usually worthwhile for research, review, and new feature work. For routine tasks, a single session is more cost-effective.